# Decision guide: configuration or default in the Claude Code managed settings API

Claude Code managed settings are handled in the Claude API by beta organization endpoints under `/v1/organizations/claude_code/managed_settings/`. Of the three resources there, `rbac_groups` concerns RBAC Groups, the groups that organization members can belong to. This guide covers the other two, `configuration` and `rbac_group_default`.

**Do you need to know the current mode or the RBAC Group order?** Call Get Claude Code Managed Settings Configuration, which retrieves both for the organization.

```
GET /v1/organizations/claude_code/managed_settings/configuration
```

**Are you changing the mode, the order, or both?** Update Claude Code Managed Settings Configuration covers all three cases, and it makes the change as one atomic write.

```
POST /v1/organizations/claude_code/managed_settings/configuration
```

**Is the question what a member outside the ordered groups receives?** In `rbac_groups` mode, members who are in none of the RBAC Groups in `rbac_group_order` get the default Claude Code managed settings. Get RBAC Group Default Claude Code Managed Settings retrieves them.

```
GET /v1/organizations/claude_code/managed_settings/rbac_group_default
```

**Should those defaults change or be emptied?** Update RBAC Group Default Claude Code Managed Settings sets them or replaces them, and `null` clears them.

```
POST /v1/organizations/claude_code/managed_settings/rbac_group_default
```

Both resources pair a `GET` for reading with a `POST` for writing on a single path. The choice between them depends on the target: mode and order belong to `configuration`, and the default settings themselves belong to `rbac_group_default`.